**Questions and answers: versions and drift in the Zoom Video SDK for Android**

These answers reflect the Android versioning reference in the Zoom plugin for Claude, a partner-built plugin in the GitHub repository anthropics/knowledge-work-plugins that helps developers plan, build and debug Zoom integrations.

*Which SDK build does the reference describe?*
It cites the package `zoom-video-sdk-android-2.5.0.zip` as its evidence. The internal version of that package is `v2.5.0 (37500)`.

*Will method names stay the same in other releases?*
The reference says not to count on it. Developers should expect method additions and renames across releases of the Zoom Video SDK, so a name seen in one release may differ in another.

*What does it recommend doing about that?*
Its advice is to pin the SDK version per release train. To pin a version is to hold the dependency at one chosen version, so that it changes only when the team decides to change it.

*Can crawled documentation be relied on alone?*
The reference is cautious here. A crawl is an automated collection of documentation pages, and a crawl of the docs subpages may miss dynamic pages. It lists this among the contradictions or drift to watch.

*When should details be checked, and against what?*
They should be confirmed against the official docs at build time. A developer working on a release other than 2.5.0 has two reasons to do so: the reference is based on the 2.5.0 package, and it expects methods to be added or renamed between releases.